Two bugs reached the maintainer of a knitting-pattern editor in the same week. A designer's finished cardigan file was replaced with no way back, and a request to change one "k2tog" altered every row containing it.

Both trace to how the app implements the Claude API text editor tool (`text_editor_20250728`), whose commands run in the developer's code.

The `create` command takes `path` and `file_text`, and it overwrites a file that is already there. The handler should therefore make a backup whenever the file exists.

The `str_replace` command takes `path`, `old_str` and `new_str`, and replaces exactly one occurrence. Finding 0 matches for `old_str` is an error, and so is finding more than 1. The handler reports the error so Claude can recover:

```json
{
  "type": "tool_result",
  "tool_use_id": "...",
  "content": "old_str matched 14 times; exactly one match is required",
  "is_error": true
}
```